A patent with a D-prefix is a design patent, and the Claude for Legal contributing guide wants an infringement question about it routed to the ordinary-observer test rather than through the utility-patent workflow. The branch that does this belongs in the infringement triage skill itself. Counting on the model to override the wrong workflow is what the guide warns against, even though one plugin-level guardrail in `CLAUDE.md` would allow that override: "Scaffolding, not blinders."